A Claude API spend total that looks 100 times too large may come from reading cents as dollars. Cents are the unit used for the `amount` values that the Usage and Cost Analytics API returns from `GET /v1/organizations/analytics/cost`. A script that sums those values for a dollar profile, or divides them by token counts to derive effective rates, has to convert before labeling the result as dollars. A sum of 12,000, for example, is $120.